Dropping the failing thinking blocks is one of two options for a running Claude Sonnet 5.5 or Claude Haiku 5.5 conversation that needs an edit, or already has one, during a move to Claude Sonnet 5.6. The other is to finish the conversation on the current model. To drop blocks, send the `thinking-binding-controls-2026-08-01` beta header and keep this setting until the conversation ends:

```json
"thinking": {
  "type": "adaptive",
  "block_binding": { "prefix_mismatch_behavior": "drop_block" }
}
```

Treat this as a stopgap, because dropping blocks can raise output tokens.